Changing one existing ACL (access control list) rule on a Zoom calendar takes a PATCH to the rule's own path:

```
PATCH /calendars/{calId}/acl/{aclId}
```

That operation is `Patchacl`. A GET on the same path reads the rule (`Getacl`), and a DELETE removes it (`Deleteacl`). To see all rules of the calendar or add a new one, the shorter path `/calendars/{calId}/acl` is used, with GET for `Listacl` and POST for `Insertacl`. The Zoom plugin's Calendar reference in anthropics/knowledge-work-plugins files these Zoom Calendar API operations under the acl tag.